An IT administrator at a logistics company wants every engineer to get the same internal tool connection in Claude Code. He tries it from his own laptop, running `claude mcp add` with `--scope managed`, and gets:

```text
Cannot add MCP server to scope: managed
```

`claude mcp add-json` fails the same way. The managed scope contains the MCP servers an organization provides through the `managedMcpServers` managed setting, and Claude Code reads those servers from managed settings only. The add commands therefore can't write a server there.

To reach everyone in the organization, the administrator adds the server to `managedMcpServers` in the managed settings he deploys. If he only wanted the server without organization-wide delivery, he could add it to a writable scope instead: `local`, `user`, or `project`, with `local` as the default.